Claude Duet is a proactive agent from Anthropic that does work for a person using a cloud-based computer, or the person's own computer if they allow it. It can use all the apps and services the person has chosen to connect to Claude. Closing the app does not stop it, because it runs continuously. While the user is away, Claude Duet can read their inbox, draft replies, book things and run routines. Anthropic says its own team runs Claude Duet on their accounts and uses it for work every day.